# Decision guide: an internal host app or a branded meeting interface on iOS

A developer who uses the partner-built Zoom plugin for Claude, found in Anthropic's knowledge-work-plugins repository on GitHub, can consult its Meeting SDK skill for iOS app patterns. The iOS high-level scenarios file there offers three: telehealth client app, internal host app, and branded custom in-meeting experience. The questions below help separate the last two.

**Will the app's user start meetings and moderate them?** If so, the internal host app scenario is the match, and it has three parts.

1. Begin the meeting through the host start flow, which uses `ZAK`.
2. Hold back moderator tools until host privilege is confirmed, and enable them only then.
3. Run policy checks for recording and for participant management.

**Is the goal a meeting screen with the app's own branded look?** Then the branded custom in-meeting experience applies, also in three parts.

1. Take parity with the default UI as the baseline to start from.
2. Add custom UI modules for the controls and views that have been selected for customization.
3. Maintain a fallback path to use when an SDK update causes advanced features to regress.

**What is each scenario careful about?** The host scenario sets conditions on what a user may do: privilege is confirmed before moderation, and policy is checked for recording and for managing participants. The branded scenario sets conditions on how the interface is built: the default UI is the starting point, customization targets chosen controls and views, and a fallback stays available for regressions that follow an SDK update.